An instructor at a coding bootcamp is writing a lab in which students start an agent with one instruction and then print that instruction back. Students keep passing a bare string and don't know where the text ends up.

Claude Managed Agents (beta) expects a `user.message` event whose `content` is a list of blocks. Placed in `initial_events`, it seeds the session (an agent instance within an environment) at creation. The create response doesn't echo it, so the Python SDK code lists the session's events, keeps the user messages and prints their text blocks:

```python
seeded_session = client.beta.sessions.create(
    agent=agent.id,
    environment_id=environment.id,
    initial_events=[
        {
            "type": "user.message",
            "content": [
                {"type": "text", "text": "List the files in the working directory."}
            ],
        },
    ],
)
for event in client.beta.sessions.events.list(seeded_session.id):
    if event.type == "user.message":
        for block in event.content:
            if block.type == "text":
                print(f"Seeded event: {block.text}")
```